To learn what effects AI systems have in the real world, and what patterns appear in the use of its products, Anthropic studies data in aggregated form with methods that preserve privacy. Two commitments frame the analysis: users keep their privacy, and sensitive information stays confidential. The company gives the system called Clio as an example of how this approach is carried out.